**Q: Build 2.4 of our plugin broke something. Is there a rollback endpoint in the Claude Enterprise Plugins API, or do I re-upload the old zip?**

No re-upload is needed. Promoting and rolling back are the same call: you update the plugin's served version, which is the version members receive. Send the earlier version's ID to the plugin endpoint:

```
POST /v1/organizations/plugins/{plugin_id}

{"served_version_id": "<the earlier version's ID>"}
```

When the fixed build is ready, promote it with the identical request, passing the new version's ID instead. Version IDs carry the `pluginver_` prefix. The call needs an Enterprise Admin API key, and `POST` endpoints accept the `write:plugins` scope. The Plugins API is limited to Claude Enterprise organizations; Claude Console organizations and those with HIPAA readiness enabled can't use it.